Marek, a backend developer, has written an endpoint that hands out Claude Desktop settings to anyone presenting a token. It must turn away forged tokens and also employees who aren't entitled.

His endpoint is a bootstrap server, which returns each user's Claude Desktop configuration. The reference Node.js handler for Microsoft Entra ID uses the `jose` library. A failed verification gets `401`, and a valid token without an entitled role gets `403`:

```js
import { createRemoteJWKSet, jwtVerify } from "jose";

const TENANT = process.env.ENTRA_TENANT;
const CLIENT_ID = process.env.CLIENT_ID;
const JWKS = createRemoteJWKSet(
  new URL(`https://login.microsoftonline.com/${TENANT}/discovery/v2.0/keys`),
);
const ENTITLED_ROLES = new Set(["cowork-user", "cowork-power-user"]);

// inside handleBootstrap(req, res)
const token = (req.headers.authorization ?? "").replace(/^Bearer /, "");
let payload;
try {
  ({ payload } = await jwtVerify(token, JWKS, {
    issuer: `https://login.microsoftonline.com/${TENANT}/v2.0`,
    audience: CLIENT_ID,
    algorithms: ["RS256"],
  }));
} catch {
  return res.status(401).json({ error: "invalid_token" });
}
const roles = payload.roles ?? [];
if (!roles.some((r) => ENTITLED_ROLES.has(r))) {
  return res.status(403).json({ error: "not_entitled" });
}
```

The key set comes from the tenant's JWKS URL, and entitlement is read from `payload.roles`, which must hold `cowork-user` or `cowork-power-user`.